Event organisers paste messy emails into a conference-scheduling tool, which asks the Claude API for a structured session record. During testing, a few responses end with a `schema_enforcement_failed` stop, and the app has no recovery path for them. The partial record happens to contain the right speaker name, so the developer's lenient checker marks those cases correct.

That is the wrong grade. In an eval, a `schema_enforcement_failed` stop that the app doesn't recover from is handled the same way as a refusal. It is a graded outcome rather than an error, and it is recorded as its own metric, so it is not summed with zeros from answers that were simply wrong. Its partial output must never be scored as a pass, however much of it looks right. The developer adds a separate count for these stops and makes the checker reject their fragments.